**How to draft a §512(g)(3) counter-notice with `/ip-legal:takedown --counter`**

Counter mode of the takedown skill, part of the ip-legal plugin in Anthropic's claude-for-legal repository, drafts a DMCA counter-notice under 17 U.S.C. §512(g)(3). Drafting is the middle step. It follows a check of the preconditions (the predicate) and precedes a warning checklist called the loud gate.

**1. Lay out the document.** Open with the subscriber's address block and the date. Address it to the service provider's designated DMCA agent, the same agent that received the original takedown. Add the line "Re: Counter-Notification pursuant to 17 U.S.C. §512(g)". The statutory elements follow, numbered or clearly set apart, and a signature line closes the notice.

**2. Include all four elements.** The skill says every one must be present:

1. The subscriber's signature, physical or electronic.
2. Identification of the removed material and its location before removal, meaning the URL where it was.
3. A statement under penalty of perjury that the subscriber has a good faith belief the material was removed or disabled as a result of mistake or misidentification.
4. The subscriber's name, address and telephone number, with consent to jurisdiction and acceptance of service of process.

**3. Complete the fourth element carefully.** The skill's element list specifies consent to the jurisdiction of the federal district court for the district where the subscriber's address is located. For a subscriber outside the US, it is any district in which the service provider may be found. The subscriber also accepts service of process from the person who provided the notification or that person's agent.

**4. Answer the gate.** Claude is instructed not to write the final output without the user's explicit engagement.